**When legal research comes up thin during a cease-and-desist draft**

If a configured research tool finds little or nothing for a needed authority, the choice of what happens next goes to the user. They can widen the query, switch tools, accept web search results with tags, or keep the placeholder in the draft. Claude is instructed to report the results and halt rather than fill the gap unasked from model knowledge or the web. The ip-legal plugin's cease-desist skill, in Anthropic's claude-for-legal repository, calls this rule "No silent supplement."